An engineer at a solar installer is tuning an agent that assembles site-survey reports. Her test plan lists every level of model exertion she has heard of, but she intends to try only those below the starting point, since the goal is speed. The plan for this effort sweep on the Claude API needs two corrections. First, it should include only the effort levels that the chosen Claude model accepts together with the `thinking` setting her code actually sends, which she can confirm on the effort parameter's documentation page. Second, it should reach above the model's default as well as below it: effort sets how many tokens the model spends and, in a loop, usually changes the number of calls, so the eval decides which direction helps. A higher level costs money, and the extra per report counts against her cost limit.